A computational biologist is about to normalize her expression matrix and wonders whether she will still be able to train a model that needs the original numbers afterwards. The data preparation reference in the scvi-tools skill of Anthropic's Bio-Research plugin marks this point as critical: "Always preserve raw counts before any normalization." scvi-tools requires raw counts, so the reference copies them into a layer, which is an extra named matrix stored in the AnnData object beside `adata.X`.

```python
adata.layers["counts"] = adata.X.copy()
```

Once that copy exists, the data can be normalized for other purposes, such as selecting highly variable genes, while scvi uses the counts layer. The layer is named when the data is registered for the model:

```python
scvi.model.SCVI.setup_anndata(adata, layer="counts")
```